# Forum answer: "Can my role see batch status but not batch results on Claude Platform on AWS?"

> We run Claude Platform on AWS with SigV4. I copied Anthropic's deny-batch example policy for a dashboard role. I want it to read a batch's metadata without reading the results. Which action do I remove from the Deny? Also, can I tidy up by moving `ListWorkspaces` into the workspace statement?

Access on this platform is controlled with IAM actions named `aws-external-anthropic:<Action>`, the prefix being the same string you use as the SigV4 service name. A policy can only be as fine-grained as those actions are.

The metadata route and the results route of a batch share one action, `aws-external-anthropic:GetBatchInference`. While the Deny includes it, the role loses both reads, and that action gives you no way to separate them.

Here is how the example (`"Version": "2012-10-17"`) is laid out:

1. Allow `CreateInference`, `CountTokens`, `GetModel`, `ListModels` and `GetWorkspace` on `arn:aws:aws-external-anthropic:*:*:workspace/*`.
2. Allow `ListWorkspaces` and `sts:TagGetWebIdentityToken` on `"*"`.
3. Allow `sts:GetWebIdentityToken` on `"*"`, with conditions on the caller and the token audience.
4. Deny the three batch actions on `"*"`:

```json
{
  "Effect": "Deny",
  "Action": [
    "aws-external-anthropic:CreateBatchInference",
    "aws-external-anthropic:GetBatchInference",
    "aws-external-anthropic:ListBatchInferences"
  ],
  "Resource": "*"
}
```

On your second question, leave `ListWorkspaces` where it is. The action is account-scoped, and a workspace ARN attached to an account-scoped action has no effect. Statement 1 uses a workspace ARN, so the action belongs in its own Allow statement with `"Resource": "*"`, which is statement 2.